Cache bypass, response inclusion and dynamic filtering (Claude running code to keep only the relevant parts of a fetched page) are features of the newer web fetch tool versions. A developer on Microsoft Foundry who needs any one of them must check the deployment's hosting first. Azure hosting stops at the basic `web_fetch_20250910`, which lacks all three. The option that supports every version is a Foundry deployment hosted on Anthropic.